# Glossary: the `source` object in Inference hooks

Each frame that Inference hooks (available only to Claude Enterprise organizations) sends to an AI security server includes a `source` object, for example `{"application": "claude-ai", "client": "web"}`. These terms explain it.

**`source.application`.** The Claude product the request came from. It is an open string, not a closed enum, so a server must not reject a request because the value is new to it. Common product values are `claude-ai`, `claude-code` and `cowork`.

**`config-test`.** The `application` value on connection tests and on the automatic recovery checks of the circuit breaker.

**`source.client`.** The kind of app in which the product is used. The two fields are separate because one product can run in several kinds of app: Claude Code can be used in a command-line tool or in a desktop app.

**`"mobile"`.** An app on a phone or tablet.

**`"desktop"`.** A desktop app.

**`"web"`.** A page in a browser. A phone's browser counts as `"web"`.

**`"cli"`.** A command-line tool.

**`"ide"`.** A code editor extension.

**Unrecognized client value.** More values might be added; handle any you don't know as if it were `null`.

**Which app is described.** On prompt frames and tool call frames, `client` normally refers to the app that sent the user's latest message. On a file frame, it refers to the app that uploaded the file. When someone drives a session on their computer from a phone, the value can be the computer's, such as `"cli"`.

**Advisory.** The status of both fields: they are routing metadata, not a trust boundary.